Testing a prompt with an eval, short for evaluation, is a skill that Claude Academy teaches in its course "Claude with Google Cloud's Vertex AI". Learners see what a typical eval workflow looks like, how to generate a test dataset, how to run the eval, and two ways to grade: model based and code based. The module that holds these lessons is called "Prompt evaluation".